Nine required arguments go into a one-time plug in TRES Finance. Three are `String!`: `hash`, `assetIdentifier` and `thirdPartyIdentifier`. Two are `ID!`: `belongsToId` and `assetId`. The remaining four are `platform` (`Platform!`), `timestamp` (`DateTime!`), `amount` (`Float!`) and `direction` (`Direction!`). The mutation that accepts them is `createPlug`, and the tres-recon-gaps skill in the TRES Finance plugin for Claude Code reads back this selection:

```graphql
transaction { id identifier platform timestamp }
```